However large the prompt on a retry is, the discount for moving a refused Claude request to another model cannot go above the cache reads of the refused request. The token count used for sizing it comes from the model serving the retry, and the cache is valued at the 5-minute write price. These limits determine the amount of fallback credit, a beta feature of Claude Platform that uses the header `fallback-credit-2026-07-01`.